**Q:** How do I identify a transcript language in Zoom RTMS, and what's the default?

**A:** Languages are numbered in the `RTMS_TRANSCRIPT_LANGUAGE` enum, and the default is 9, `LANGUAGE_ID_ENGLISH`. The Zoom plugin's RTMS data types reference (the `rtms` skill in anthropics/knowledge-work-plugins) lists 37 languages in alphabetical order, from 0 for Arabic to 36 for Vietnamese. A separate value, -1 `LANGUAGE_ID_NONE`, stands for none or auto-detect.

Other entries include 2 Cantonese, 14 German, 16 Hindi, 20 Japanese, 21 Korean, 25 Portuguese and 28 Spanish. Chinese has two values, 4 for Simplified and 5 for Traditional. French also has two: 12 `LANGUAGE_ID_FRENCH_CANADA` and 13 `LANGUAGE_ID_FRENCH_FRANCE`.